As the IT administrator for a regional logistics firm, Rafael Jimenez keeps receiving the same message from dispatchers: they want their old Claude conversations carried over to the company setup, and they cannot do it yet.

The firm has claimed its domain for Claude Enterprise, which closes personal Claude accounts on the work email domain. The option those dispatchers want is "Bring what you can," which moves eligible personal data into the organization's Enterprise workspace. It depends on Rafael: an admin must add each person, with a seat, before that person can bring data over. He should add the dispatchers and give them seats ahead of the claim deadline. If the firm has turned on HIPAA readiness or customer-managed encryption keys (CMEK), "Bring what you can" isn't available at all, and starting fresh is the only option.